**After upgrading the Anthropic Java SDK I switched to Claude Opus 4.6 with thinking enabled, and now I get a warning. Did I misconfigure something, or is that from the SDK?**

The SDK has such a warning by design. Anthropic Java SDK 2.13.0, released on 2026-02-05, added Claude Opus 4.6 and adaptive thinking, and it also added a warning for thinking-enabled usage on that new model. Using Claude Opus 4.6 with thinking enabled is the case that the warning was written for. Version 2.13.0 is also the release to look for if you want the SDK's support for adaptive thinking, since that feature arrived together with Claude Opus 4.6.